**Q: IT told us we have a self-hosted "Claude apps gateway". How do I get Claude Code logged in through it?**

You sign in with your corporate SSO (single sign-on). A Claude apps gateway is a self-hosted gateway that signs developers in with the organization's identity provider and routes inference to the cloud provider the organization configures. When your organization runs one, there are two ways to sign in to Claude Code through it: use the `/login` command in Claude Code, or sign in from VS Code. Either way, the credentials you use are your company's SSO credentials.